Staff at a print shop can open the login page from the office without trouble, but the Claude agent that quotes print jobs never finishes connecting to the shop's tool server. The login server filters incoming requests by IP address.

That filter is a known cause of OAuth failures with MCP tunnels on Claude Platform, a research preview feature. Anthropic's back end has to reach the authorization server's `/token`, `/register` and discovery endpoints, and a source-IP allowlist that blocks it breaks the flow.

The shop can choose between two fixes. One is to add Anthropic's egress ranges to the allowlist. The other leaves the allowlist as it is and routes those backend-to-backend OAuth calls through the tunnel, while the browser-facing `/authorize` endpoint stays on the existing public hostname that the allowlist already includes.